**The noise floor as a lower bound on delta**

The noise floor is the variation an eval shows between runs when nothing has changed, and `/claude-api hillclimb` measures it before the rounds of improving a Claude-powered app begin. It bounds delta, the threshold in the "until plateau" rule, which stops the loop once the target improves by less than delta for K consecutive rounds (K >= 3). Delta must be set above the noise floor. A threshold finer than the eval can resolve never fires honestly, because random movement in the score can pass for a gain.